**Organization settings > Capabilities** is where an Owner or Primary Owner enables Claude's web search for a Team or Enterprise plan account. The setting applies to the entire workspace and must be turned on first. Once it is, any member of the organization can switch web search on while starting a chat, using the "+" button in the lower left corner of the chat window, and toggle it off for chats that don't require it. Members with the new Claude experience have no toggle; Claude searches the web when it helps.